A company that wants Claude on Amazon Web Services (AWS) has four routes to consider, according to Anthropic. Two of them are for building: Claude Platform on AWS and Claude on Amazon Bedrock. One is a product rollout, Claude Enterprise in AWS Marketplace. The remaining route is a deployment of the desktop app, called Claude Desktop on Amazon Bedrock. All four are presented in the on-demand Anthropic webinar titled "Enterprise Transformation with Claude on AWS: Paths to Production".